Custom headers carry two hazards in a move from `anthropic` Python SDK 0.x to 1.x. A header can be present twice with names that differ only in upper and lower case, and a value can be of type `bytes`. Spotting either requires knowing where the project defines its header maps, which a search for `default_headers`, `extra_headers` and `ANTHROPIC_CUSTOM_HEADERS` reveals.